**I marked five blocks for prompt caching in a threaded request and it bounced. Is there a cap?**

Yes, the cap is 4. A Messages API request that sets `thread` (the beta message threads feature, header `message-threads-2026-08-12`) can carry at most 4 `cache_control` breakpoints. With more, the Claude API returns status 400 with the code `thread_unsupported_request`, and the details point to the cause:

```json
"details": {
  "error_code": "thread_unsupported_request",
  "unsupported": ["cache_control"]
}
```

For five breakpoints, the message reads "thread: a maximum of 4 blocks with cache_control may be provided when `thread` is set. Found 5." Remove `cache_control` from enough blocks to get down to 4 and send the request again. The rejected attempt used no tokens.